Database administrator Yusuf is planning a failover test for the Amazon RDS for PostgreSQL instance behind his company's Claude Code sign-in endpoint. He would like the containers to keep reporting healthy while the database is briefly unreachable.

That endpoint is Claude apps gateway, which uses the Postgres database as its store, and the load balancer's target group checks it with `GET /readyz`. Setting `store.readiness_grace_seconds` keeps tasks passing that health check through a short database outage such as an RDS failover. Anthropic's worked AWS example, which is not a supported production deployment, includes the key commented out with a value of 300. Yusuf enables it in `gateway.yaml`:

```yaml
store:
  postgres_url: ${GATEWAY_POSTGRES_URL}
  readiness_grace_seconds: 300
```

On ECS Fargate, the image build copies `gateway.yaml` into the container at `/etc/claude/gateway.yaml`, so the edited file reaches the tasks through a new image.